On x86-64 and arm Linux machines, Anthropic Sandbox Runtime (srt) needs no compiler for its seccomp layer, because pre-generated seccomp BPF filters for those two architectures ship in the package. Other architectures, which lack such filters, rely on the seccomp fallback, and that calls for a C compiler (`gcc` or `clang`) together with the seccomp library's development files. Fedora installs them with `dnf install gcc libseccomp-devel`, Arch with `pacman -S gcc libseccomp`, and Ubuntu or Debian with `apt-get install gcc libseccomp-dev`.